No off switch and no second mode: that is how thinking works on Claude Fable 5.2. A team that looks for a way to run `claude-fable-5-2` without thinking, or to select some other kind of thinking, will find neither. The one mode the model uses is called adaptive thinking, which leaves the amount of thinking to the model and is always on. Developers steer that amount by setting effort.